Anthropic's legal-clinic client-intake skill, part of the claude-for-legal repository and run as `/legal-clinic:client-intake`, tells Claude not to give advice during a client intake at a law school clinic. Its reasoning is that intake is the stage for gathering information. Advice belongs later, after the case has been analyzed and after the supervising professor has reviewed it.